An Enterprise organization may want one team to use Claude Code and the Google Drive connector while another team gets chat, web search, and the Slack connector. Access to capabilities like these, along with Claude Cowork and unified Claude, can be granted or restricted for members set to "Custom," and the same holds for connectors that the organization has added. The Claude Enterprise feature that bundles such permissions together is the custom role.